"Where does this call actually end up?" a new engineer asks while drawing the architecture diagram for a karaoke app that suggests songs with Claude. Three config files hold three different values: `"global"`, `"eu"` and `"europe-west1"`.

On Claude Models on Google Cloud (Google managed), each value names a different endpoint type, and the types differ in where they send requests.

With `"global"`, a request goes to any region that has available capacity. With `"eu"`, a multi-region endpoint, it goes to any region in the European Union; `"us"` does the same within the United States. With `"europe-west1"`, a regional endpoint, it goes only to that named region, and `"us-east5"` works likewise.

So `"eu"` and `"europe-west1"` need different boxes on the diagram: the first covers a broad geography and the second a single region. The regional box also needs a note that it serves only Claude Sonnet 4.6 and earlier models.